**`~/.npm/_logs` in the Claude Code sandbox**

`~/.npm/_logs` stopped being writable by default for sandboxed commands in Claude Code 2.1.359, released January 5, 2027. The change covered macOS and Linux. In the same step, commands that run inside the sandbox began writing npm's logs to the sandbox's temp folder, so that folder is where those logs now end up.